Monitoring code that expects a session to leave `running` right after an error can keep waiting when async tools are in use. In Claude Managed Agents (beta, header `managed-agents-2026-04-01`), this is expected behavior while scripts are open, because many errors halt the agent without ending its scripts. After a `session.error` event on the stream, an interrupt is the way to end whatever scripts remain open.